Replay Theater is a Claude Code mod from the anthropics/claude-code-playground repository that replays the last turn's file edits as diffs. When a step comes from an Edit tool call, the mod compares the call's `old_string` with its `new_string`. It does not compare the whole file before and after the edit, and the step does not show the file's line numbers.